A small bakery has a hand-drawn croissant mascot that regulars keep asking to see on a mug. The owner, Theo, has the picture file and wants to know what physical items it could end up on.

Fourthwall's plugin in the Claude marketplace starts from exactly that kind of file. According to its listing, the plugin turns a logo or image into real products, and it names t-shirts, hoodies, hats, mugs, stickers and plushies. The listing leaves the range open, adding "whatever swag / apparel you can dream up." Theo's mug is on the named list, and so are stickers for the counter and a plushie. He would add the Fourthwall plugin to Claude, provide the mascot image and type which product he has in mind.